**Q: Can I just copy a Claude Agent SDK session file to another machine? I remember it had to land in the folder for the exact same project.**

Copying works. Persist `~/.claude/projects/<encoded-cwd>/<session-id>.jsonl` from the first run, where `<encoded-cwd>` is the absolute working directory with non-alphanumeric characters replaced by `-`. On the new host, restore it inside any directory under `~/.claude/projects/` before you call `resume`.

Your memory matches older behavior. Before Claude Code v2.1.223, the lookup was scoped to the current project directory and its git worktrees. From v2.1.223, Claude Code searches beyond the current project directory to find the ID. SDK versions that bundle an older CLI still use the narrower lookup, so check which CLI version yours bundles.